**Reviewing a teammate's federation rule: with `ref` and `event_name` both set, are we done?**

*It's a GitHub Actions rule made through the Anthropic Admin API in Python. Its `match` argument has these claims:*

```python
"claims": {"repository_id": "<repo-id>", "repository_owner_id": "<owner-id>",
           "ref": "refs/heads/main", "event_name": "push"}
```

One step remains, on the GitHub side: protect the main branch. A workload identity federation rule maps matching GitHub tokens to your service account, and any job started by a push to main satisfies these claims.

Your teammate was right to include `"event_name": "push"`, and it should stay. The `"ref": "refs/heads/main"` claim is not enough alone, because outsiders can start some other events on main. The event claim excludes those, and branch protection covers the pushes that still match.